**Q: I bought extra usage credits on my Claude Pro plan. Those get refunded when I cancel, right?**

No. Cancelling a Claude Pro, Max, or Ultra subscription doesn't refund any usage credits you've purchased. The balance stays on your account, but usage credits can only be used with an active paid plan. Because cancellation takes effect at the end of your current billing period, your plan remains active until then and you can still spend the credits during that time. Once the paid plan ends, you can't use the balance unless you have an active paid plan again. Usage credits also have their own expiration and refund rules, which are worth reading before you cancel.